**Q: Does a hard limit on calls per task need anything else around it? Ours fires on Claude API agent runs and the user gets nothing back.**

It needs a last-call message. A cap on calls per task is enforced by your application code, and the model can't see it. That makes it a crude stop for a loop that never finishes: it ends the task with no answer.

On the turn before the cap, tell Claude that its next call is its last, so it answers instead of being cut off. Keep the cap itself above what healthy tasks need. Read the migration notes for your target model before adding the message, because some models read harness text inside or straight after a tool result as a possible prompt injection.